`ArchiveEnvironment`, `ArchiveVault` and `ArchiveMemoryStore` each have a hard-delete counterpart among the AWS IAM actions (prefix `aws-external-anthropic`) of Claude Platform on AWS: `DeleteEnvironment`, `DeleteVault` and `DeleteMemoryStore`. An archive action authorizes `POST /v1/{resource}/{id}/archive`, and a delete action authorizes `DELETE /v1/{resource}/{id}`. In both patterns, `{resource}` stands for `environments`, `vaults` or `memory_stores`. The two actions in each pair are separate, so a policy can name `ArchiveVault` without naming `DeleteVault`, or the reverse.